**A skill's toggle, description and instructions when Claude isn't using it**

The toggle, the description field and the instructions of a skill (a package of knowledge and workflows) are the things to check when Claude isn't using it. Verify that the skill is toggled on in Customize > Skills. Check that its description field clearly explains when it should be used, and that its instructions are clear and well-structured. You can also be more explicit in the request, for example: "Use my brand guidelines skill to create a presentation."